**`dataset.json` in the prompt evaluation workflow**

`dataset.json` is the file where Claude Academy's "Building with the Claude API" course stores its generated evaluation dataset, the list of tasks used to test a prompt. It is created in the same directory as the notebook, and it lets the tasks be loaded easily later during evaluation. The Python code writes the `dataset` variable with an indent of 2:

```python
with open('dataset.json', 'w') as f:
    json.dump(dataset, f, indent=2)
```